**My preflight check reads `capabilities.code_execution` before adding the code execution tool. Correct field?**

*It has the right name, so I never questioned it.*

The name is misleading for that purpose. After the October 6, 2026 update to the Claude Models API, the field that says whether a model accepts the code execution tool is nested under `server_tools`:

- `capabilities.server_tools.code_execution` reported whether the model accepts the code execution tool.
- `capabilities.code_execution`, at the top level, reported whether code can call your request's other tools.

Point your preflight check at the nested field. Keep the top-level one for cases where you want code to call the other tools in the request. Read them from `GET /v1/models` or `GET /v1/models/{model_id}`.